Nadia handles marketing for a regional theater. Her director asks which of two subscription offers works better and where new subscribers come from, and a raw count of form entries will not answer either question.

The skill for this in the Email List Growth - Automations.app plugin, listed in the Claude marketplace, is `email-signup-testing-and-attribution`. The listing says it measures email list growth and runs signup A/B tests, which compare two versions, with confirmed opt-ins, attribution, subscriber quality, cost and downstream outcomes.

Those measures map onto Nadia's problem. Confirmed opt-ins count people who confirmed their subscription, attribution links a signup to where it came from, and downstream outcomes are what happens after someone joins. Subscriber quality and cost round out the comparison of her two offers. She installs the plugin by selecting "Add to Claude" on its marketplace listing.